An operations lead is choosing an AI tool for a logistics team whose work involves long manuals and conversations that stretch over weeks. Staff currently keep a notes file and paste it in whenever the AI model seems to lose the thread. He wants to know which product features address that problem.

Claude Academy's AI Capabilities and Limitations course names them in its Working Memory lesson: memory features, compaction, projects or workspaces, larger context windows, and multi-agent workflows. All of them answer the same limitation. An AI model attends only to its context window, a fixed-size workspace, and the window's limit acts as a cliff where material can be silently truncated. These features exist to push that cliff further out. The lead can take the five items as a checklist and see which ones each candidate tool offers.